**Q: My script fetches plugins one by one while a colleague's job runs plugin validations. Each endpoint gets its own rate limit, right, so we won't collide?**

You can collide. Get Plugin (`GET /v1/organizations/plugins/{plugin_id}`) in the Claude Enterprise Plugins API allows 300 requests per minute, and that budget isn't private to the endpoint. All Plugins API `GET` requests and all validation requests draw from the same 300 per minute.

The limit is counted for the organization in which the key was created. If the key has no organization of its own, it is counted for the parent organization. When your key and your colleague's key were created in the same organization, your lookups and their validation calls share one allowance, so plan the combined request rate to stay within 300 per minute.